The canva-ad-creative skill designs testable Canva ad concepts and placement-specific versions. It does this without launching ads, so its work covers the design of the ads and not their launch. The skill is included in Canva Design Skills - Automations.app, a Claude marketplace plugin from Automations.app that provides twelve independent Canva design workflows.